`anthropic_beta_telemetry_destination` is a data source in the Anthropic Terraform provider, which is installed from the source address `anthropics/anthropic` and is in public beta. It reads one OpenTelemetry destination. A destination is made of four things: an OTLP/HTTP endpoint, the request headers sent with every delivery to that endpoint, a setting for what the exported spans contain, and the set of workspaces it covers. Because the provider is beta pre-release software, breaking changes may require updates to a configuration that uses it.

```hcl
data "anthropic_beta_telemetry_destination" "example" {
  destination_id = "tdst_..."
}
```